**Q:** I already uninstalled the Claude Science desktop app. Did I just lose all my projects?

**A:** A normal uninstall doesn't remove them. Uninstalling the standalone Claude Science app keeps your work in its data folder, which is `.claude-science` in your home folder unless you chose another location. You can't reinstall the app, but you don't need it: add your work to Claude at claude.ai/move-claude-science by choosing the **orgs** folder inside that data folder. On Team and Enterprise, an admin may need to allow adding work first.

The exception is on Windows, where uninstalling with `--purge` permanently deletes your work. If the app is still installed on another Windows machine, don't use that flag, and don't delete the data folder by hand.